A client may need to learn which protocol versions a server supports, which capabilities it offers (such as tools, resources or prompts) and what its identity is. Version 2026-07-28 of the Model Context Protocol (MCP) documentation places this function, called discovery, in the JSON-RPC 2.0 based data layer. The request that an MCP client uses for the query is `server/discover`.